**What do I send Claude when a tool has started but isn't finished?**

*So I've kicked off my test run on another thread, great. But Claude's tool call needs an answer and I have no output yet. What goes back to the Messages API?*

Send a running result. With async tools on Claude Platform, on a model that supports them, this is a `tool_result` block that carries the call's `tool_use_id`, sets `"status": "running"`, and has content saying that the work is underway. In Python, with `tool_use_id` taken from Claude's call and `package` from its input, the block looks like this:

```python
result = {
    "type": "tool_result",
    "tool_use_id": tool_use_id,
    "content": f"Started the tests of {package}. They are still running.",
    "status": "running",
}
```

The real output follows later in a final result for the same call.